# Worked example: a monorepo session in Claude Code 2.1.319

A developer keeps a monorepo with this layout and has Claude Code's Bash sandbox turned on:

```text
shop/
  services/billing/.claude/skills/
../shared-tools/
```

She starts an interactive session from `shop/` and adds a second directory:

```bash
claude --add-dir ../shared-tools
```

Three behaviors introduced in version 2.1.319 (November 6, 2026) shape what happens next.

**The billing skills are missing.** They sit in a `.claude/skills` folder beneath the folder she started in. That release limited such nested skills, while the Bash sandbox is on, to loading only if Claude Code is started in that folder or taken there with `/cd`. She can use `/cd` to move to `services/billing`, or begin again from inside it:

```bash
cd services/billing
claude
```

**The marketplace from `shared-tools` isn't available yet.** That directory defines `extraKnownMarketplaces` and `enabledPlugins`. Since 2.1.319, a directory added with `--add-dir` contributed `extraKnownMarketplaces` only after its own trust dialog was accepted, and in interactive sessions the same gate applied to `enabledPlugins`. Her session is interactive, so both settings wait until she accepts the dialog for `shared-tools`.

**A `which` command stops for approval.** Claude tries to run `which` through the Bash tool with a flag that isn't in the lookup/display set. The release made the Bash tool ask permission before running `which` with flags outside that set, so she sees a prompt and decides whether to let it run.